**After I send `/compact` through the Claude Agent SDK, what tells me that the history was actually summarized, and how big it was beforehand?**

Watch the message stream for a system message whose subtype is `compact_boundary`. It reports the result of compaction, and it arrives only when compaction really ran. If the message never shows up, nothing was compacted.

The message carries `compact_metadata` with two values you can read:

- `pre_tokens` is the token count before compaction, for example `1842`.
- `trigger` says what triggered the compaction, for example `manual` when you sent `/compact` yourself.

In TypeScript, read them as `message.compact_metadata.pre_tokens` and `message.compact_metadata.trigger`. In Python, use `message.data["compact_metadata"]["pre_tokens"]` and `message.data["compact_metadata"]["trigger"]`.